**Don't Claude's questions go to a different handler than its permission requests?**

*I assumed that `canUseTool` in the Claude Agent SDK was only for approving tools, and I've been looking for the separate callback for clarifying questions.*

Both kinds of request come to `canUseTool` (`can_use_tool` in Python), and the tool name that the callback receives tells you which one you have. A tool name such as `"Bash"` or `"Write"` means that Claude made a tool call which the permission flow hasn't already approved or denied, so the user needs to allow or reject it. The name `"AskUserQuestion"` means that Claude is asking the user a question. Check the first argument (`toolName` in TypeScript, `tool_name` in Python) and show an approval prompt or a question prompt to match.